**Can I refer to my own Agent Skill by a short name, the way `xlsx` works?**

Short names like `xlsx` belong to Anthropic's pre-built Skills. A custom Skill, meaning one you upload and manage through the Skills API, is identified by a generated ID shaped like `skill_01AbCdEfGhIjKlMnOpQrStUv`. Pair that ID with the `type` value `custom` in the `container` parameter of a Claude Messages API request. In Python:

```python
container={
    "skills": [
        {
            "type": "custom",
            "skill_id": "skill_01AbCdEfGhIjKlMnOpQrStUv",
            "version": "latest",
        }
    ]
}
```

Replace the sample ID with the one generated for your Skill. Availability differs as well: Anthropic Skills are open to all users, while a custom Skill is private to your workspace. Code execution is required for both.